**Q: My Python prototype needs a Managed Agents memory store, and our production service is in Go. Which value do I keep after creating it, and do field names match across SDKs?**

Keep the store's ID. In the Python SDK, creating a Claude Managed Agents memory store (a beta feature that persists agent memory across sessions) takes a `name` and a `description`:

```python
store = client.beta.memory_stores.create(
    name="User Preferences",
    description="Per-user preferences and project context.",
)
print(store.id)  # memstore_01Hx...
```

The returned `id` looks like `memstore_...`, and it is the value you supply when you attach the store to a session. The names differ only in capitalization: the Go SDK, like the C# SDK, spells them `Name`, `Description` and `ID`. Write the description with care, because the agent is given that text.